It can be tempting to confirm a test-loaded backup of self-hosted Claude Managed Agents by booting a server against it and looking around. Doing so has real effects outside the test: unfinished turns from the backup execute again, your inference provider and MCP servers receive calls, and stored files could be deleted if you use the Files API. An error-free load is already the passing result, so leave `<database>_restored` without a server and drop it afterward.